**Budget hit, scripts still open, async tools on. What works and what doesn't?**

On the primary thread of a Claude Managed Agents session (beta), a stop at the budget blocks two things. Any new call that an open script makes fails, and the failure produces no event, so you won't see it in the event stream. Your next message is rejected with a 400 error.

One edge case involves timing. If the API accepted a message just before the session reached the cap, that message waits. It stays waiting at least until you raise the budget or remove it.